Sending an invitation, updating someone's role, adding a person to a group and inspecting a custom role can all be done programmatically in a Claude Enterprise (claude.ai) organization. The tool for this is the set of user management endpoints in the Admin API. Custom roles can be read there but not edited. If your organization is on Claude Console (Claude Platform) instead, expect the member and invite endpoints to work and the group and custom-role endpoints to be unavailable.